A solar installer's quoting tool prints a line each time a request leaves for Claude and each time an answer returns. It does this with two small callbacks attached to the custom HTTP client that it gives the `anthropic` Python SDK, and the developer wonders whether they survive the upgrade to 1.x.

These callbacks are event hooks on the `http_client`. In 1.x they receive `request` and `response` arguments of `httpx2` types, because the SDK moved from `httpx` to that maintained fork. The attributes match, so the hook bodies stay as written. Only annotations and `isinstance` checks naming `httpx.Request` or `httpx.Response` change.

```python
import httpx2

def on_request(request: httpx2.Request): ...     # was httpx.Request
def on_response(response: httpx2.Response): ...  # was httpx.Response
```

The client itself must also be `httpx2`-based, as `anthropic.DefaultHttpxClient` already is. Passing an old `httpx` client as `http_client=` raises `TypeError` at construction.